Two things must be true for an artifact made by a Claude Managed Agents (beta) agent to become downloadable through the Files API. The agent needs a way to create files, which means `write` or `bash` is enabled in its toolset. The file also has to be saved in the directory that session-scoped `files.list` / `files.download` captures, namely `/mnt/session/outputs/`. Self-hosted environments (`config: {type: "self_hosted"}`) are the exception: their sandbox lacks that directory, and their outbound-polling worker does not send deliverables back.